Launch is three weeks away, and Kwame, the project manager bringing Claude to his university, notices a gap in the plan. Nobody has written down where a student or professor should go when something doesn't work. So far, early questions have landed in his personal inbox.

Anthropic recommends that a university set up a documented support channel for user escalations before going live with Claude for Education. The recommendation fits how support is divided. Anthropic Support directly assists Primary Owners and Owners, who are among the account's managers. Individual users either self-serve with the Claude Help Center or escalate questions through university support channels.

Kwame should therefore establish the university's escalation channel and document it ahead of launch day, so that the second path exists when users first need it.